**`contentBlock.text()` isn't giving me a String in the Anthropic Java SDK. What's the right way to output the answer?**

That method returns an optional text block, not the text itself. A `Message` from the Anthropic Java SDK exposes its reply as content blocks through `message.content()`. For each block, `contentBlock.text()` holds a text block only when one is present, and calling `.text()` on that inner object yields the words to print:

```java
message.content().forEach(contentBlock ->
    contentBlock.text().ifPresent(textBlock -> IO.println(textBlock.text())));
```

`ifPresent` runs the print only for blocks that carry text and skips the rest. `IO.println` is JDK 25 style; on an earlier JDK, write `System.out.println(textBlock.text())` in its place.